**Conflicting group settings for one plugin on Claude Enterprise**

Take a Claude Enterprise member who is in two user groups, one with a plugin set to **Not available** and the other with it set to **Installed by default**. That member gets **Installed by default**. **Required** outranks **Installed by default**, which outranks **Available to install**, and **Not available** comes last. This ranking is the rule for members in several groups, under which the most permissive setting wins.